**If I block cookie import for our Claude organization, that wipes whatever people already imported and locks them out of those sites, correct?**

Neither happens. Turning off **Import cookies from other browsers** on a Claude Team or Enterprise plan stops new imports into the built-in browser: the option to import cookies disappears for users, and the Claude desktop app refuses an import. Cookies and site data that were brought in before the change remain until the user clears their browsing data or until they expire. Users also keep the ability to sign in to sites directly in the built-in browser. An app that's already running may need up to an hour to pick up the change.